The Orshot connector allows Claude to render what Orshot's listing calls "true video". Such a video can carry per-element animations and transitions, and its soundtrack can come from the user's brand kit, the collection of colors, fonts, images, videos and audio that Orshot keeps for a brand. The connector also offers free motion previews, which the user can view before spending a render.